A Team plan owner who doesn't want members letting Claude act on websites through a browser extension has to switch that extension off, because it starts out enabled on Team plans. The extension is Claude in Chrome, and the organization-wide switch is **Enable for your team**, located on the Organization settings > Claude in Chrome page.